A remote session marked `pending` is still being provisioned, and the Claude Compliance API has no transcript for it yet. Remote sessions are the ones that run in the cloud, as opposed to local sessions on users' machines. Calling such a session's messages endpoint returns 404, and it keeps doing so until the session starts. This is one of the 404 responses that does not indicate deleted content.